**Can I make a Claude Code rule apply only to my API code?**

Yes. Rules in Claude Code are instructions for specific constraints or conventions, and a rule that concerns only certain files can be scoped with `paths:`. If your rule applies only to `src/api/**`, scoping it this way keeps it out of context during unrelated work, because a path-scoped rule loads only when matching files are touched. Anthropic's June 18, 2026 article on steering Claude Code gives "all API handlers must validate input with Zod" as an example of a rule. It also names an API-specific rule without paths as a pattern worth reconsidering, since an unscoped rule is always loaded and always costs tokens.